**Q: So D&B Finance Analytics for Claude is basically just a company data lookup, right?**

Its listing describes more than a lookup. The Claude marketplace entry for D&B Finance Analytics says the product combines four ingredients: D&B business intelligence, financial risk insights, predictive analytics and workflow capabilities. The stated aim of putting these together is that organizations "can bring credit and portfolio management processes directly into AI-driven workflows." Business information is therefore one part, alongside risk and predictive analysis and the workflow side, which the listing says lets teams "move from insight to action." Using it requires a D&B Finance Analytics license.